**Testing traps in prompt development**

The testing traps in prompt development are two habits: testing a prompt once and accepting it, and testing it a few times with a tweak or two. Engineers commonly fall into them. It is natural to write a prompt for a serious Claude API application and still not test it thoroughly enough. The cause is a tendency to underestimate how many edge cases, or unusual situations, real users will encounter.